**Troubleshooting: the advice is cut short, or there is no advice at all**

An application using the Claude API advisor tool (beta, server-side) gets an `advisor_tool_result` block that doesn't hold complete guidance. The advisor is the model being consulted, and the executor is the model that receives its advice. Start by reading the tool definition:

```json
{
  "type": "advisor_20260301",
  "name": "advisor",
  "model": "claude-opus-5-6",
  "max_uses": 2,
  "max_tokens": 1500
}
```

The `type`, `name` and `model` fields make up the basic definition. The two limits shown are optional, as is `caching`, and each limit leaves its own trace.

**Case A: the result block carries `stop_reason: "max_tokens"`.** The advisor reached the per-call output cap, here 1500 tokens. That cap covers thinking and text together, so the visible advice can be shorter than the number suggests. The executor sees the advice with a truncation note appended. The advisor was told about the limit: with `max_tokens` set, the server emits a block in the advisor's prompt stating the remaining token budget, so that it shapes its output toward the cap. If the advice needs more room, raise `max_tokens` on the tool definition.

**Case B: the block's `content` is an error object.**

```json
{"type": "advisor_tool_result_error", "error_code": "max_uses_exceeded"}
```

Here the number of consultations in one request went past `max_uses`, which is 2 in this definition. Raise the value if the task warrants more consultations, and make sure code that reads `content` handles this object.

In short, `max_tokens` bounds the size of one consultation, while `max_uses` bounds how many occur per request.